Two symptoms can appear together in Claude Desktop on 3P: the built-in local Microsoft 365 connector is gone from settings, and the tools of every plugin's MCP servers are blocked. This combination occurs when the app rejected the connector's entry because of an invalid label list and that entry was the only one in `managedMcpServers`. The block on plugin tools lasts until the list is corrected. The field to repair is `sensitivityLabels` in the connector's entry.